The owner of a small fabrication business has no software integrations switched on, only spreadsheets and exported files, and asks whether setting up the Claude for Manufacturing plugin is even possible for her.

It is. The plugin's `onboarding` skill requires no connector. It will test Microsoft 365, Oracle NetSuite, Infor M3 and Autodesk Fusion where a plant uses them, but any other system is simply named in the interview and runs on exports.

What she gets at the end is the same either way. Onboarding writes a memory block called Plant context, which holds the plant's settings, including any commercial rates that the plant confirms. It also renders a config profile page, so she can see the recorded setup laid out in one place.